Giving Claude a file or a whole folder as context in VS Code can be done in two ways with the Claude Code extension. In the Explorer, a right-click on the item offers **Claude Code: Add to Chat**. While writing in the prompt box, a partial name is enough: to find `AuthService.ts` or `auth.js`, enter `@auth` and choose the match. The character that starts this lookup is `@`.